**Which GitHub connector fits an Enterprise Server instance or read-only access**

A company whose code lives on GitHub Enterprise Server cannot use GitHub's hosted option, because the remote connector reaches github.com and nothing else. An admin who wants to choose tool groups with `toolsets` or drop write tools with `readOnly` finds the same gap, since the remote connector limits tools solely through `toolPolicy`, set per tool. For Claude Desktop on third-party inference, both needs point to the local connector, the server bundled in the app. It connects to Enterprise Server through `host` and accepts all three controls.